# Decision guide: will Claude run code for this prompt?

Adding the code execution tool to a Claude API request makes a sandboxed container available, but it does not force Claude to use it. Supported models, `claude-opus-5-6` among them, first evaluate whether running code would help with the question.

| Kind of request | Expected behavior |
|---|---|
| Math with large numbers, many steps or precision-sensitive results | Runs code |
| Data analysis, file parsing or visualization | Runs code |
| Executing an algorithm or a simulation | Runs code |
| A prompt that explicitly says "run," "compute" or "execute" | Runs code |
| Simple arithmetic or a well-known math fact | Answers directly |
| Factual, conversational or creative request | Answers directly |
| Simple unit conversion or translation | Answers directly |

For a request that falls between the rows, state the wish outright. A phrase such as "run code to verify this" is the way to ask. This Python SDK call declares the tool by its versioned type and the name `code_execution`, and adds that instruction:

```python
import anthropic

client = anthropic.Anthropic()

response = client.messages.create(
    model="claude-opus-5-6",
    max_tokens=4096,
    messages=[
        {
            "role": "user",
            "content": "What is the sum of the primes below 100? Run code to verify this.",
        }
    ],
    tools=[{"type": "code_execution_20250825", "name": "code_execution"}],
)
```

To see which path was taken, look through `response.content`. Commands that Claude ran appear as `server_tool_use` blocks alongside their results, ahead of the closing text.

One more check applies before assigning a task to the tool. The container is cut off from the internet, so a computation has to be possible with the libraries that are already installed there. Claude cannot fetch an extra package while the request is running.